Samira, a security analyst, is wiring Claude upload events into her team's monitoring tool. A teammate suggests copying each file's reported Microsoft Purview sensitivity label into their inventory as its official classification.

The Claude Compliance API supplies those labels in `purview_sensitivity_labels` on the `claude_file_uploaded` activity, returned by `GET /v1/compliance/activities`. The values come from unsigned text inside the file. For that reason they are a signal to alert on, not proof of how the file is classified. Samira can have the tool raise an alert when the `labels` entries show a label of interest, and leave the inventory's classification column to another authority.

One more property matters if her organization has a customer-managed key: the values in `purview_sensitivity_labels` are not encrypted with that key.